**chart_of_accounts.txt in tres-erp-rule-suggestions**

`chart_of_accounts.txt` is the file in which the `tres-erp-rule-suggestions` skill, from the TRES Finance plugin for Claude Code, has Claude record an organization's accounts. The data comes from a GraphQL query that excludes deleted accounts:

```graphql
query {
  integrationAccount(isDeleted: false, limit: 500) {
    totalCount
    results { name value type }
  }
}
```

The file opens with `CHART OF ACCOUNTS (N accounts):`. Accounts are grouped by type, and each one is written as `"<name>" (<value>)`.